**Q: I upload full-size images and let Claude downscale them. How do I get its coordinates back onto my original?**

Compute the resized dimensions Claude used, clamp x and y to them, then scale each axis. In Python:

```python
x = min(max(x, 0), resized_width)
y = min(max(y, 0), resized_height)
x_original = x * original_width / resized_width
y_original = y * original_height / resized_height
```

The resized size is the largest aspect-preserving one within the limits of the model you called. Claude 4.7 and later models use the high-resolution tier (2576 px long edge, 4784 visual tokens), and all other models use the standard tier (1568 px, 1568 tokens). Picking the wrong tier raises no error and silently shifts every coordinate, so recheck the limits when you switch models.